A game studio writes branching quest scripts with Claude through Amazon Bedrock (bedrock-runtime). A single script often needs more output than one request allows, so a tools programmer has been stitching fragments together by hand.

Resumable Messages remove that stitching: a paused turn returns a resumption token, and sending the token back with the complete blocks lets Claude carry on. On Amazon Bedrock (bedrock-runtime), the feature is in beta on the Messages API for eleven models: Claude Fable 5.2, Claude Mythos 5.2, Claude Fable 5.1, Claude Mythos 5.1, Claude Fable 5, Claude Opus 5.5, Claude Opus 5, Claude Opus 4.8, Claude Sonnet 5.5, Claude Sonnet 5, and Claude Haiku 5.5.

The programmer picks one of those models and uses the `resumption-2026-10-08` beta header. Two conditions apply on this platform: calls must go through InvokeModel rather than Converse, and AWS GovCloud is excluded.